**`application/x-www-form-urlencoded` at a connector's `/token` endpoint**

This is the content type Claude uses for both the initial OAuth token exchange and later refresh requests to a remote MCP server's authorization server:

```http
Content-Type: application/x-www-form-urlencoded
```

The `/token` endpoint must accept it, per RFC 6749 section 4.1.3. Certain web frameworks parse only JSON bodies by default. When that makes the endpoint answer `415 Unsupported Media Type`, registering a form-urlencoded body parser resolves it.